In a marina berth-booking assistant, the sync code reads a customer's list of Claude connections only when the customer is currently linked, and it treats whatever comes back as the full set. Both choices need revisiting.

Under Claude Platform OAuth (beta), the response to `GET /v1/user_profiles/{id}` carries `oauth_connections.data` for any status: `connected`, `disconnected` or `not_connected`. The list holds that user profile's connections to the app, where each connection is a record tying a customer's Claude organization to the profile. There's no need to gate the read on `connection_status.type`.

The list stops at 100 connections. Before the sync concludes that a stored `connection_id` (`ocon_…`) is absent, it should look at `truncated`, which is set when the list might be incomplete.